**Glossary for handling tool requests across Managed Agents threads**

The terms below belong to Claude Managed Agents, which is in beta, and appear in code that responds to subagents in a multiagent session.

**Session.** A stateful resource. Its transcripts remain stored until you delete them.

**Session thread.** The thread in which one agent of a multiagent session works. Thread IDs look like `sthr_01DEF...`.

**`requires_action`.** A `stop_reason` type on a `session.thread_status_idle` event, meaning that the thread is waiting on your client. A full stop reason reads `{"type": "requires_action", "event_ids": ["sevt_01XYZ..."]}`. The event's `session_thread_id` and `agent_name` (for example, `code-reviewer`) identify the waiting subagent.

**`event_ids`.** The list inside that stop reason of the calls your client has to answer.

**`evaluated_permission`.** A field on a tool call. The value `ask` marks a call for your client to answer. It is written `evaluatedPermission` in the Java and PHP SDKs and `EvaluatedPermission` in C# and Go.

**`tool_use_id`.** The field in a `user.tool_confirmation` event that identifies the call being answered. SDK spellings are `toolUseId` (Java), `toolUseID` (PHP) and `ToolUseID` (C#, Go).

**`custom_tool_use_id`.** The matching field in a `user.custom_tool_result` event, which returns a custom tool's output. SDK spellings are `customToolUseId` (Java), `customToolUseID` (PHP) and `CustomToolUseID` (C#, Go).

**Routing.** What the server does with either response event for a subagent's call: it sends the event to the correct session thread automatically.